**Handover memo: connecting our Claude Team plan to a Console organization**

You're taking over our Claude Team subscription, and one job is still open: claiming the monthly Claude API credits that come with it. The claim works by linking the plan to a Claude Console organization, which then receives the credits.

Check your permissions in two places first. On the Team plan you must be the Primary Owner or an Owner. In the Console organization you must hold the Admin or Billing role. One without the other isn't enough. If we decide to start a fresh organization, create it at platform.claude.com beforehand or during the claim flow.

The link itself is made on claude.ai. Open **Organization settings > Billing**, find the **API credits** section, and select the organization that should receive the credits. (Max and Ultra subscribers use **Settings > Billing** instead.) Read the program terms before you finish, because linking is how you accept them.

Choose the organization carefully. A plan links to exactly one Console organization, and an organization can take credits from only one plan. You can't switch the link yourself afterward; a change means contacting support. Pick the organization where we intend to build.

For budgeting, Standard seats contribute $20 USD each and Premium seats $100 USD each, all pooled into a single monthly balance that is capped at $500 USD. Every monthly credit, the first one included, uses the seats on the plan at the start of that billing month. A team with three Standard and two Premium seats gets $260 USD. If it adds a third Premium seat, the increase to $360 USD shows up in the following month's credit.